**An Apple refund request doesn't cancel Claude for iOS**

An Apple refund request for a subscription bought on Claude for iOS asks Apple to return a payment made through the App Store. It does not cancel the subscription. Refunding and cancelling are two separate actions, so a person who submits a request at reportaproblem.apple.com must also cancel the Claude subscription in order to avoid future charges.